**Listing Claude models with AWS credentials**

A team holding an AWS access key ID, secret access key and session token can retrieve the available models with a SigV4-signed request:

```bash
curl https://aws-external-anthropic.$AWS_REGION.api.aws/v1/models \
    -H 'anthropic-version: 2026-10-21' \
    --aws-sigv4 "aws:amz:$AWS_REGION:aws-external-anthropic" \
    --user "$AWS_ACCESS_KEY_ID:$AWS_SECRET_ACCESS_KEY" \
    -H "x-amz-security-token: $AWS_SESSION_TOKEN" \
    -H "anthropic-workspace-id: $ANTHROPIC_AWS_WORKSPACE_ID"
```

The region appears twice, once in the hostname and once in the signing string, which ends in `aws-external-anthropic`. The workspace is named in a header, `anthropic-workspace-id`, and not in the URL. This command is the Claude Platform on AWS form of List Models, an endpoint covered in the beta Claude API reference.